Platform support for fine-grained tool streaming, which sends tool input without server-side buffering or validation, is at stable status everywhere it is offered. The platforms are the Claude API, Amazon Bedrock, Amazon Bedrock (bedrock-runtime), Claude Platform on AWS, Claude Models on Google Cloud (Anthropic managed), Claude Models on Google Cloud (Google managed), and Microsoft Foundry.